Session and events are the two Claude Managed Agents (beta) concepts that describe an agent at work. A session is one instance of an agent, running inside an environment, that handles a specific task and generates outputs. Events are the messages that the agent and your application exchange. User turns are events, and so are tool results and status updates.